**I'm new to the Anthropic Python SDK. Could someone show a full request where I supply my own chunks and get citations back?**

Send a user message containing a `document` block followed by your question. The document's `source` uses the `content` type, which makes it a custom content document where each text block is one citable chunk:

```python
import anthropic

client = anthropic.Anthropic()

response = client.messages.create(
    model="claude-opus-5-6",
    max_tokens=1024,
    messages=[
        {
            "role": "user",
            "content": [
                {
                    "type": "document",
                    "source": {
                        "type": "content",
                        "content": [
                            {"type": "text", "text": "First chunk"},
                            {"type": "text", "text": "Second chunk"},
                        ],
                    },
                    "title": "Document Title",
                    "context": "Context about the document that will not be cited from",
                    "citations": {"enabled": True},
                },
                {"type": "text", "text": "Summarize this document."},
            ],
        }
    ],
)
print(response)
```

The `"citations": {"enabled": True}` setting on the document block turns the feature on. This example calls the Messages API with `claude-opus-5-6`, and all active models support citations.